**I work in support, not legal. Will the privacy-legal plugin let me go ahead and send a data request response on my own?**

If your configured role is Non-lawyer, the dsar-response skill in Anthropic's claude-for-legal repository asks whether an attorney has reviewed the letter and won't proceed without an explicit yes. Its reason is that the content, claimed exemptions and omissions are reviewable by a regulator, and misstatements become enforcement exposure. Without a review, it generates a one-page brief for the attorney: data subject, right invoked, applicable regimes, data located, what is withheld and under which exemption, verification posture, deadline and three things to ask. For finding a lawyer, it points to the professional regulator's referral service, such as a US state bar.